**I'm the engineer who runs our Claude Enterprise MCP tunnel, and a token just leaked. Do I handle the whole cleanup, or does someone else need to be pulled in?**

You need an Owner, and that person acts first. In the leak response for an MCP tunnel, "Owner" means someone with the Owner or Primary Owner role. They start immediately on the tunnel's page, which they open from **Organization settings > Tunnels** in claude.ai (claude.ai/admin-settings/tunnels).

The rest of the work is split by name. Steps that name the Owner, such as revoking the token, belong to the Owner. As the engineer who runs the tunnel stack, you do every step that doesn't name the Owner, for example printing the certificate authority fingerprint of each install.